A reviewer opens the results of an improvement effort on a Claude-based warehouse inventory assistant and finds a spreadsheet in which every tiny wobble is highlighted. He can't tell which edits mattered.

The final report of an eval hill-climb, the run-change-rerun loop started by `/claude-api hillclimb`, handles this with a per-round table. Each row holds the round, a one-line description of the change, the train score (cases read while iterating), the test score (held-out cases), and the guardrail columns with their baseline ratios. Emphasis is selective: only deltas that clear noise get flagged, while the others are suppressed or greyed out. That choice steers the reader's eye to what actually moved. For the inventory assistant, the developer rebuilds the table with those columns and removes the highlight from every delta that sits inside the noise.